A telemetry backend that gets no data from a Claude Code session may be waiting on a broken header script: exports fail for as long as that script errors out or prints output that breaks its requirements. In an interactive session, Claude Code flags the problem a single time through a terminal notification, with the failure described after `See /status:`. The script is the one set as `otelHeadersHelper`, and the notification begins `otelHeadersHelper failed; telemetry is not being exported.`